**My Claude Code session has gone sideways and I don't know which tool to grab. What are my options?**

It depends on the kind of trouble. If the work itself took a bad turn, `/rewind` rolls both the code and the conversation back to a checkpoint. If you suspect your setup, `/doctor` runs a checkup that diagnoses installation and configuration issues, and it can fix them too. Problems that show up at runtime are what `/debug` diagnoses. When it looks like a bug in Claude Code, `/feedback` reports it with session context attached. All four are commands that you type at the start of a message inside the session.